**Q: Subagents reuse the parent's prompt cache on the Claude API, don't they? I budgeted them as nearly free on input.**

A: They don't. A subagent (a nested agent loop that the parent delegates a step to) starts with a fresh prompt prefix, and no prompt cache is shared between it and the parent. The cached prefix your main agent has built up gives the subagent no discount. Put that cost on one side of the scale before delegating. On the other side is what the subagent saves: it absorbs heavy tool results in its own loop, hands back one line, and can optionally run on a cheaper model. Self-contained, bulky steps are the ones where that trade is meant to be made.